Claude for Manufacturing, a plugin in anthropics/claude-plugins-official, stores a plant's memory on three private artifact pages. `Plant setup: <company>` carries the file `setup/plant-context.txt`, and `Plant rates: <company>` carries `setup/plant-rates.txt`. `Open work: <company>` carries `setup/open-work.txt` together with `inquiries/` and `sourcing/`. Skills read and publish these pages with the artifact tools, which are `Artifact` in Claude Code and `mcp__claude-artifacts__*` in Cowork; either counts. An older page may hold `setup/plant-context.md` or `setup/plant-rates.md`, and a skill reads that version when the `.txt` file is not there.